**Q: Schema validation in my memory handler rejected a `str_replace` call because `new_str` was missing. Was the call malformed?**

The call was valid, and your schema is too strict. For the Claude API memory tool (`memory_20250818`), `str_replace` takes `path`, `old_str` and `new_str`, and `new_str` is optional. When it's present, it replaces `old_str` in the file:

```json
{
  "command": "str_replace",
  "path": "/memories/project.txt",
  "old_str": "Status: in review",
  "new_str": "Status: shipped"
}
```

When it's omitted, your client-side handler should delete `old_str` and put nothing in its place:

```json
{
  "command": "str_replace",
  "path": "/memories/project.txt",
  "old_str": "Blocked on design\n"
}
```

After a successful edit, the recommended return is `"The memory file has been edited."` followed by a snippet of the edited file with line numbers.